**If my script pushes a bad IP allowlist, can our admins still get into settings to undo it?**

That depends on one field. Read the list with the Claude Admin API (`GET /v1/organizations/ip_allowlist`, in beta under the header `anthropic-beta: admin-ip-allowlist-2026-10-22`). While the allowlist is on, `enforcement.admin_access.type` shows where the people who manage it, such as admins or owners, can open the settings page:

- `any_address`: from any address, if the page is available to your organization. Try it from an address outside the list before you depend on it.
- `listed_addresses_only`: only from an address that is on the list.

```json
"enforcement": {
  "type": "enabled",
  "admin_access": { "type": "any_address" }
}
```

Check this value before your first write.